**New admin here. What kind of key do I need to lift a block on connector requests through the Claude API?**

You need an Admin API key that carries the `write:connector_requests` scope. That is the credential accepted by the Delete Connector Request Block endpoint, `DELETE /v1/organizations/connector_request_blocks/{directory_connector_id}`, which removes your organization's block on one directory connector so that members can request it again. Pass the key as a bearer token:

```bash
-H "Authorization: Bearer $ANTHROPIC_API_KEY"
```

The key is only part of what the call requires. The endpoint is in the beta Connectors API, which is open to Claude Enterprise organizations only and not to those with HIPAA readiness enabled, and each request also needs the header `anthropic-beta: ce-connectors-2026-09-16`.